**Thinking blocks ride along in the cached request**

Thinking blocks, the reasoning content in Claude's responses, cannot be marked with `cache_control` on the Claude API. They still reach the prompt cache as part of the request content when a subsequent call includes tool results and passes the thinking back to continue the conversation. Tool use is where this commonly happens: Claude thinks, requests a tool, and the application returns both the thinking and the result. This caching behavior takes place even if the request has no explicit `cache_control` markers.